**I put `SELF_HOSTED_RUNNER_STARTUP_TIMEOUT_MS: "15"` in my Helm values to match the 15-minute default. That's right, isn't it?**

It isn't: that value means 15 milliseconds. The Claude Code self-hosted runner, the process that executes cloud sessions on your hosts (public beta, Team and Enterprise plans), takes durations in minutes or seconds as CLI flags, but the paired environment variable is always in milliseconds, which the `_MS` suffix signals. These two settings are equivalent:

```
--exit-if-unused-min 10
SELF_HOSTED_RUNNER_IDLE_SHUTDOWN_MS=600000
```

Most runner flags have a matching environment variable, though not all of them do. When you set both the flag and the variable, the flag takes precedence.